An e-commerce security lead is writing the checklist for upgrading self-hosted Claude Managed Agents on Kubernetes from 0.18.0 to 0.20.0. The draft assumes that existing keys can stay and that network policies already seal off the sandboxes where agents run code. Both assumptions need testing.

First, earlier releases could expose secrets, so the upgrade includes checking which secrets to replace. The `CHANGELOG.md` in the new archive is also worth reading: go through each later release's entry and look for security fixes that call for replacing keys.

Second, network policies may not cover pings. Some Kubernetes network plugins let pings bypass those policies, which means a sandbox might be able to send data out inside them. The checklist should include confirming that pings are blocked on this particular cluster, since the outcome depends on the plugin in use.